**My Claude Code sessions get huge. Does the fast mode rate climb once the context gets long?**

It doesn't. Fast mode pricing in Claude Code is flat across the full 1M token context window, so the rate late in a very long session is the same fast mode rate that applied at the beginning. There is no step up as the context grows.

That flat rate is higher per token than standard speed, though, which is the price of the quicker responses. Length also matters when you toggle: the first time you enable fast mode in a conversation, everything so far is billed as a cache write at fast mode pricing, so enabling it at the start costs the least.